"Take minor updates automatically, review only major ones" is the house rule at a company that makes greenhouse-monitoring software. A developer who is adding the Anthropic Terraform provider to manage the company's Claude Platform resources wonders whether the rule is safe for it.

It isn't fully safe. The provider generally follows Semantic Versioning 2.0.0 conventions, but some backward-incompatible changes can ship in a minor version. The provider is also in beta, so resource types and their arguments can change in ways that require updates to your configuration. A build that picked up a minor release unattended could meet a configuration that needs editing first.

The remedy is to commit the Terraform lock file, which records the provider version in use, to the repository. The team then chooses when to take a new release, and can make any configuration updates in the same change.